**Diagnosing a 400 when listing RBAC Roles**

When a request to list roles through the Claude API fails with HTTP status 400, the status alone does not distinguish between the endpoint's two specific errors, since both share it. Read `error.details.error_code` in the response body. Apart from the general HTTP errors that any method can return, the beta List RBAC Roles endpoint, which is for Claude Enterprise organizations only, may put `organization_type_not_supported` or `parent_organization_required` in that field.